# Architecture of the Modal demo in claude-quickstarts

In Anthropic's managed agents, a self-hosted environment is a work queue: sessions wait there until a process you control claims them and runs them in a sandbox. The Modal demo in the anthropics/claude-quickstarts repository, at `managed-agents/self-hosted-sandboxes/modal/`, runs those sessions in Modal Sandboxes. Each session gets one Sandbox, and a webhook starts it. The demo has two files.

The first, `modal_sandbox_webhook.py`, is a Modal app. It receives Anthropic's `session.status_run_started` webhook and verifies it with `client.beta.webhooks.unwrap()`. It then drains the environment's queue with `client.beta.environments.work.poller(drain=True, auto_stop=False)` and starts a Sandbox for every session it claims. The webhook serves only as a wake-up signal. Since each delivery drains everything that is queued, a single delivery recovers any that were missed.

The second file, `sandbox_runner.py`, runs inside the Sandbox and calls `client.beta.environments.work.worker(...).handle_item()`. That call builds the per-session tool context and downloads the agent's skills into `/workspace/skills/<name>/`, a step that fails in the demo's default setup because the skills API accepts only the environment key. It next runs a `SessionToolRunner`, which covers the heartbeat, reconcile, the event stream, dispatch of `bash`, `read`, `write`, `edit`, `glob` and `grep`, and result posting. On exit it force-stops the work item. The repository's Daytona demo uses an identical copy of this file.

Storage is tied to the session and not to the Sandbox. A per-session `modal.Volume` is mounted at `/workspace`, so the agent's working tree and any downloaded skills survive when the sandbox restarts for the same session.